`name` and `toolset_name` are the two fields an application dispatches on when it executes calls from Claude's computer use toolset (`computer_toolset_20260801`). The first identifies the member tool, an individual action such as `left_click`, and the second reads `computer`. The application walks through every `tool_use` block of the Messages API response in order, selects the action from that pair of fields, and performs it with the block's `input`. Execution takes place on the developer's own container or virtual machine.